# Reply to a customer: "Why did only our new Bedrock account start rejecting requests?"

Thanks for the details. You run the same Claude harness in two Amazon Bedrock accounts, it replays `thinking` blocks, it rewrites earlier history between turns, and `prefix_mismatch_behavior` is unset in both. Only the account that first used Claude in September 2026 returns 400s.

The error comes from preserved thinking's prefix check, which verifies that the conversation before a replayed `thinking` block is unchanged. `prefix_mismatch_behavior` controls the handling of a mismatch, with the values `"error"` and `"drop_block"`. When it is unset, a default applies, and defaults differ by model and by surface.

On models other than Claude Opus 5.6, Claude Sonnet 5.6, Claude Fable 5.2, Claude Mythos 5.2 and Claude Mythos 5.1, a request without the field might or might not get the 400. Bedrock and Vertex add a date to that rule. The 400 applies to accounts and projects that first used Claude there on or after August 31, 2026, and earlier ones might or might not get it. Your model is outside that list of five, and your September account falls after the cutoff.

Please do not treat the older account as safe. A request that passed with the field unset promises nothing about later requests, including ones moved to a new organization or cloud account. The edits in your history exist in both accounts, and the older one can start returning 400s as well.

Our recommendations:

1. Fix the edits, so that history sent earlier is left unchanged.
2. Set `prefix_mismatch_behavior` explicitly in production. `"drop_block"` needs `adaptive` thinking.
3. Monitor the mismatch entries or the 400s after the change.